A router told to "never answer, always delegate" cannot act as an agent that replies to users and calls tools on its own. For that reason those rules have to go as soon as the first subagent is folded in and the router takes over as main agent. The fold step of Anthropic's single-agent-loop-kit bundles the rule deletion with that first fold, as one change measured by one eval run.